Thirty-seven pre-built skills, ranging from renewal prep to meeting follow-up, let Claude work from a seller's book of business. Whatever action Claude takes goes back into Salesforce, and it does so under the permissions that the seller already holds. Anthropic announced this offering on its Claude for sales page as a beta named Salesforce in Claude.